**Too narrow or too broad: diagnosing an Agent Skill description**

"Too narrow" and "too broad" name two ways an Agent Skill's `description` can miss during trigger testing. A description may be too narrow when should-trigger queries, the prompts meant to activate the skill, are failing; broaden its scope or add context about when the skill is useful. It may be too broad when should-not-trigger queries activate the skill falsely; add specificity about what the skill does not do, or clarify the boundary between it and adjacent capabilities.